**Our conversations replay thinking blocks and send `thread`. Does either rule out async tools?**

Neither does, though both need care. Async tools on the Claude Messages API let you answer a slow call with `status: "running"` and deliver its result later.

Thinking blocks in earlier responses are supported. Read the async tools guidance on tool use before you add or edit the wait tool entry in a conversation that has already started, or before you edit or drop an earlier call or result. Declare the wait tool in `tools` on the first request.

The `thread` request field is supported with limits. Review its async tools rules before sending it, particularly if you change earlier messages or drop messages after compaction.